Pressing "Stop" in a real estate listing generator halts the agent, and the app then marks the whole batch job as cancelled and queues its threads for cleanup. The batch is a workflow run, started by an agent with dynamic workflows turned on.

The app assumes too much. In Claude Managed Agents (beta), `user.interrupt` stops the agent while it runs, but it ends no workflow run. The end of a run is reported by `workflow_run.status_ended`, so the "cancelled" label should not be tied to the interrupt.

The cleanup queue is unnecessary too, since the server archives a workflow run's threads itself. To tell those threads apart, read `workflow_run_id` on `session.thread_created`. It holds the run's ID for a workflow run's thread and is `null` for any other thread (`None` in the Python SDK).